**When layout is easier to see than to parse**

Layouts and structures are things Claude can analyze by looking, provided the input can be turned into a picture. For a PDF form, an Agent Skill (instructions and scripts packaged for Claude) can list a first step of running `python scripts/pdf_to_images.py form.pdf`, followed by a step where Claude examines every rendered page for field locations and field types. The author must supply that conversion script, since it is an example name and not ready-made code. This authoring technique is called visual analysis, and it relies on Claude's vision capabilities.